The investment thesis is told in narrative form at the end of a financial data pack, using concise paragraphs, bullet points and clear headers. Risk factors appear with their mitigation strategies, and management is assessed along with its track record. Competitive strengths receive a detailed writeup, growth opportunities and strategic initiatives are described, and a summary of the thesis is included. The datapack-builder skill in the anthropics/financial-services repository names this sheet Investment Highlights and makes it Tab 8 of the Excel workbook.